**Q: If I give Claude a wallet address through the Nansen plugin, I'll just get a list of token balances, won't I?**

You get more than balances. The Nansen plugin's listing in the Claude marketplace describes wallet analysis in four parts. The first is a full portfolio that includes DeFi (decentralized finance) positions and perp (perpetual contract) positions. The second is PnL, or profit and loss, both realized and unrealized. The third is the wallet's top counterparties. The fourth is related addresses, such as first funders and deployers. Among the plugin's read-only data tools are `address_portfolio`, `wallet_pnl_summary`, `address_counterparties` and `address_related_addresses`, which use Nansen API credits.